A freelance web developer has edited her workflow file six times in an afternoon, and every run still fails to authenticate. Before changing the YAML again, she should find out whether the credential works at all.

For authentication errors in the Claude Code GitHub Action, the first step is to confirm that the API key or OAuth token is valid by testing it locally with `claude`, the Claude Code command run in a shell. If the credential fails on her own machine, the workflow file isn't where the fix lies. If it works locally, she can move on to debugging the workflow, including whether the key or token is set in the repository secrets.

Setups on Amazon Bedrock, Google Cloud's Agent Platform, or Microsoft Foundry authenticate differently, through OIDC identity federation, and have separate cloud provider troubleshooting steps.